While trimming a container image, a DevOps engineer spots a globally installed npm package in a harness whose orchestration is written in Python. He is tempted to remove it.

In the archived riv2025-long-horizon-coding-agent-demo repository, that package has to stay. The core agent loop and tool invocation run on the Claude Agent SDK, listed in `requirements.txt` like this:

```
claude-agent-sdk>=0.1.6      # Core: runs Claude agent sessions
```

This is the SDK that runs Claude, and the project's hooks are registered there. It requires the Claude Code CLI, the command-line tool shipped as the npm package `@anthropic-ai/claude-code`, which is why the Dockerfile installs that package globally. Removing it would take away a dependency that `claude-agent-sdk` needs.